Every night, a law firm's job copies billing codes into claude.ai. Its author keeps a local table of codes already sent, fearing duplicates if the job crashes and reruns.

That table isn't needed to prevent duplicates. With Claude Enterprise project tags (labels on claude.ai projects, made of a tag key and a value), adding a value to a tag key's list through the beta Admin API is safe to repeat. A value already on the list comes back unchanged. The field worth checking is `archived_at`: a timestamp there means the value is archived, and it is `null` otherwise. In the Python SDK:

```python
client = anthropic.Anthropic()

tag_value = client.beta.organization.apps.project_tag_keys.values.create(
    "tkey_011CApj74oBi3YEPAowfXi4W",
    value="CC-4410",
)

if tag_value.archived_at is not None:
    print("archived:", tag_value.value)
```

The first argument is the tag key's ID. The SDK sends the `ce-project-tags-2026-10-09` beta header itself.